**Memory as a filesystem a session is born with**

Agents on the research desk in Anthropic's cwc-workshops repository do not call a separate memory API. According to the workshop, memory in Claude Managed Agents is a filesystem that the session has from birth. For an analyst to get it, the code that creates the analyst session must include the shared desk memory as a `memory_store` resource, granting `read_write` access and supplying mount instructions. Participants write that attachment during Act 3 of the research-desk workshop, in `src/lib/analysis.ts`, at the stub marked TODO(workshop-5).